**Q: There was a lawsuit over the Lake Tahoe lead cables. How did a small community group make sense of the court paperwork?**

The Tahoe Lead Removal Project used Claude to help review the legal filings from both sides of the dispute, which Anthropic's case study describes as complex and convoluted. According to the case study, this let the team understand the arguments and the differences in opinion without having to draw its own conclusions or be overly influenced by partisan writing. The group could also extract key takeaways without sorting through dozens of pages of legalese.